What a customer describes in a support ticket is a symptom, the behavior or error they see, and it may point to a different category than the underlying cause does. A failed login looks like an account matter, yet it is classed as a bug when a bug is what prevents access. Letting the root cause decide the category, rather than the described symptom alone, is one of the triage best practices in the `/ticket-triage` skill of Anthropic's customer-support plugin.